Hana writes internal upgrade guides for a company whose tools use the Model Context Protocol (MCP). She was planning to compare the old and new specification texts line by line and then ask around to learn which SDKs had caught up.

The release milestone of the MCP release cycle gives her better starting material. On the release date, these items are published:

- the specification
- release notes
- implementation and migration guidance
- an SDK readiness summary

Hana can read the release notes first, base her upgrade steps on the implementation and migration guidance, and consult the SDK readiness summary when deciding what to tell teams about their SDKs. Releases come every six months, generally on the last Tuesday of March and September, so she reserves time for this work twice a year.